Whether a proposed AI use case is approved, allowed with conditions, or refused depends on what a team has recorded under two headings of its practice profile: `## AI use case triage criteria` and `## Use case registry`. That profile lives at `~/.claude/plugins/config/claude-for-legal/ai-governance-legal/CLAUDE.md` and also supplies the red-line definitions and the required controls for conditional outcomes. The tool that reads it and issues an APPROVED, CONDITIONAL or NOT APPROVED classification is Step 4 of the use-case-triage skill in the ai-governance-legal plugin (repository anthropics/claude-for-legal).